**I've got a Claude Code session running in the background. I think I can just resume it and even hand it a new instruction. Is that correct?**

Correct, as of Claude Code 2.1.285. Before that release, `/resume` and `claude --resume` refused a session that was running in the background; now they open it. You can also supply a prompt on the command line:

```bash
claude --resume <id> "prompt"
```

The text in quotes is sent to the background session as its next turn, and `<id>` identifies which session you mean.